**Worked example: writing the comment that goes on the ticket**

Suppose Claude has finished a launch review using the launch-review skill from the product-legal plugin in Anthropic's claude-for-legal GitHub repository, and the launch cannot ship until three conditions are met. The skill requires two outputs in a fixed order. The privileged memo is printed first. It is internal legal work product, filed in the matter file (Drive, a DMS, or wherever the plugin config directs) and shared only inside the privilege circle. A divider follows, and then a redacted block. The skill gives this example of the divider and block:

```markdown
---

## SAFE TO POST TO TRACKER (non-privileged)

**Launch status:** Blocked pending conditions below.

**Conditions:**
- [ ] Attach completed PIA to ticket — Owner: [PM] — Due: [date]
- [ ] Remove "most accurate on the market" copy from homepage draft — Owner: [Marketing] — Due: [date]
- [ ] Confirm with GC before changing retention window — Owner: [PM] — Due: [date]
```

Each line is an instruction with an owner and a due date attached, and a launch status sits above the list. Nothing else is allowed. The block carries no work-product or privilege header, no risk rationale, no internal legal discussion, no regulatory citations and no escalation notes.

Wording needs a second look even when those categories are absent. A condition can give away the legal theory behind it through its phrasing alone, and in that case Claude is told to restate it as the action to take. The skill's illustration swaps "retaliation risk" for "route to GC before term date." The second version tells the reader what to do and when, without naming the concern.

Only this redacted block is pasted to the tracker.